A member who installs a Claude plugin for the first time generates two `claude_plugin_downloaded` records in the compliance feed (`GET /v1/compliance/activities`), because the install is both an explicit action and the plugin's first delivery to that member. Explicit installs, updates and downloads are marked `user_action`. A fetch that creates the member's install record, which also happens when a distributed plugin first arrives by background sync, is marked `first_delivery`. A value of `unspecified` is possible as well. These labels are the values of the activity's optional `reason` field.